Low scores cluster in one corner of a test set for a mystery-novel plotting assistant built on the Claude API. Opening the transcripts by hand, the developer finds that some outlines stop mid-sentence and that a few replies decline the request, yet the quality grade shows only a low number for both.

An eval runner (the script that feeds each test input to the app) can record side-channel metrics, which are per-case facts logged separately from the output-quality grade. Two of them fit here: whether the model refused, and whether it hit `max_tokens`. In an eval built with `/claude-api build-eval`, both are on the menu of metrics offered when grading is decided. Picking them adds them to `perf_fields` in `_state.json`, and they show as columns in the report's full viewer, so cut-off outlines and refusals can be told apart case by case.